# From text to ranking: what a Voyage AI embedding call does

Anthropic has no embedding model of its own, so retrieval for a Claude application relies on an outside provider such as Voyage AI by MongoDB. This passage follows one sentence through a Voyage AI model and into a ranked result.

**A prompt is attached.** Before embedding begins, the `input_type` parameter determines a prefix. With `input_type="query"`, the text "Which rivers support irrigation?" is embedded as "Represent the query for retrieving supporting documents: Which rivers support irrigation?". With `input_type="document"`, the prefix is `"Represent the document for retrieval: "`. Every retrieval task, including retrieval-augmented generation (RAG), should set the parameter rather than leave it out or pass `None`, because labeling the role of the text can produce better dense vectors and therefore better retrieval.

**A neural network compresses the meaning.** Much as generative models do, embedding models use neural networks to capture semantic context and compress it. The result is the embedding, a list of numbers that makes semantic similarity measurable. Voyage AI's researchers tune each component of this process, among them the model architecture, data collection, loss functions and the choice of optimizer.

**Vectors are compared.** The vectors that Voyage AI returns are normalized to length 1. Dot-product similarity, cosine similarity and Euclidean distance can all be used on them, and the normalization ties the three together. Cosine similarity is equivalent to the dot product, and Euclidean distance orders results exactly as cosine similarity does. The practical difference is speed: the dot product is quicker to compute than cosine similarity.